A bookkeeper who runs her own small practice hears from a client that Anthropic has released some new assistant app, one that works on its own rather than waiting for a question. She wants to know what it is called, when it came out, and whether it is finished software.

The app is Claude Duet. Anthropic's Claude changelog announced it on October 21, 2026, describing it as a new app in which Claude acts as a proactive agent. The entry is titled "Claude Duet is now available as a research preview" and carries a Beta label. So the answer on its status is that, as of that date, Claude Duet was offered as a research preview. Access at the announcement was by waitlist, beginning with Pro, Max, and Ultra subscribers in the US.